How many API keys does a company with eight enrolled subsidiaries need in order to check every subsidiary's Access Transparency transparency log (beta)? One is enough, provided it is a parent-organization key. Such a key reaches the log of each enrolled child organization through Anthropic's Compliance API, and each request names the child it wants in the `organization_id` parameter. The reach extends to enrolled children, and the checks themselves stay separate: every child gets its own verification with its own state.